**Events in the web Zoom Video SDK**

A browser app learns what happens in a Zoom Video SDK session by registering listeners with `client.on(eventName, handler)`, and each handler receives a payload. The Session Join Pattern in the Zoom plugin, a partner-built Claude plugin in Anthropic's knowledge-work-plugins repository, registers seven listeners after joining.

One event concerns the connection. The payload of `connection-change` carries `state` and `reason`. When the state is `'Closed'`, the example logs the reason and runs its cleanup; when it is `'Reconnecting'`, it logs the attempt.

Three events track participants. Both `user-added` and `user-removed` deliver arrays of users. The first is the place to create UI containers for newcomers, and the second calls `stream.detachVideo(user.userId)` for each person who left. The third, `user-updated`, fires on changes such as a name or mute state.

The event that the example marks as critical for rendering is `peer-video-state-change`:

```javascript
client.on('peer-video-state-change', async (payload) => {
  const { action, userId } = payload;
  if (action === 'Start') {
    const element = await stream.attachVideo(userId, VideoQuality.Video_360P);
    document.getElementById(`video-${userId}`)?.appendChild(element);
  } else {
    await stream.detachVideo(userId);
  }
});
```

An `action` of `'Start'` attaches the video and places the returned element in that user's container. Any other action detaches it.

The last two events relate to sound. `current-audio-change` provides `action` and `type`, which the example logs. `active-speaker` provides an array, and the example reads `payload[0].userId` only when that array is not empty.